**Q: My transcription bot never speaks, so I was going to join the Zoom meeting with both audio and video switched off. Good plan?**

Only half of it matches the "Transcription Bot (Linux)" guide in the partner-built Zoom plugin for Claude. Video is turned off because the bot doesn't need it, but audio stays on because it is needed for transcription. The relevant join parameters for the Zoom Meeting SDK for Linux are:

```cpp
auto& params = join_param.param.withoutloginuserJoin;
params.isVideoOff = true;   // Bot doesn't need video
params.isAudioOff = false;  // Need audio for transcription
params.app_privilege_token = obf_token;  // From Step 1
```

The same block passes the OBF token, the token for joining external meetings that the bot gets from the Zoom REST API, in `app_privilege_token`.